**`AWS_REGION` and the TypeScript Bedrock client**

`AWS_REGION` is the environment variable that the TypeScript `AnthropicBedrock` client, from `@anthropic-ai/bedrock-sdk`, reads when `awsRegion` isn't set. If the variable is missing too, requests to Claude on Amazon Bedrock's `bedrock-runtime` endpoint go to `us-east-1`. A region stored in `~/.aws/config` is not read, which sets this client apart from the Python `AnthropicBedrock` client.

```typescript
import AnthropicBedrock from "@anthropic-ai/bedrock-sdk";

// Region: AWS_REGION if present, otherwise us-east-1
const client = new AnthropicBedrock({
  awsAccessKey: "<access key>",
  awsSecretKey: "<secret key>"
});
```